**Q: I want to kick off a long workflow in the Code tab of the Claude desktop app, but I'm close to my usage limit. If I hit it halfway through, do I have to start over?**

You shouldn't need to. Claude Code 2.1.323 (November 12, 2026) changed workflows in the desktop app's Code tab so that they pause when they reach a usage limit and continue after the limit resets. Your workflow would wait at the point where the limit was hit and carry on once the reset happens. The change was stated for workflows in the desktop app's Code tab specifically.